**Q: We use Claude Code on Windows, and our skills contain shell commands with doubled backslashes. Anything to worry about after updating?**

Yes, review them. On Windows, Claude Code 2.1.340 (December 8, 2026) changed how Bash commands treat backslashes so that they match Git Bash. Check your skills and instructions for commands with two backslashes in a row. Look at your hooks as well: 2.1.341 (December 9, 2026) changed Bash on Windows to refuse most commands whose backslashes a `PreToolUse` hook doubled. Remove such a hook, because it hasn't been needed since 2.1.340 and it can make `rm` delete the wrong files.